Priya builds internal tools for a recruiting agency. Her web framework turns each incoming Zoom notification into an object automatically, and she converts that object back into text before checking that the message is authentic. The secret is right, the data looks identical, and the check still fails.

Her problem is the round trip through JSON. The Zoom plugin's webhooks troubleshooting guide, in Anthropic's knowledge-work-plugins repository, says to verify signatures using the exact raw request body bytes. A body that has been parsed and serialized again can have different whitespace or key order, and an HMAC (the keyed hash used for the signature) computed over that altered text won't match.

The fix is about order of operations. Priya captures the raw body before JSON parsing happens and uses those untouched bytes as the body in `v0:{timestamp}:{body}` when computing the HMAC.